**Letting Claude find files and messages in your apps**

"Find last quarter's board deck in my Drive and summarize its main points" works once Google Drive is connected: Claude searches your Drive for the deck and replies with a summary. Gmail, Microsoft 365, and Slack are other examples of apps Claude can draw on mid-task in unified Claude, the combined chat and Cowork experience (Pro, Max, Ultra, and Team or Enterprise with **Chat and Cowork unified** on). To link an app, open **Plugins** or **Explore** if your sidebar shows one, or otherwise go to **Customize > Connectors** at claude.ai/customize/connectors.